Two terminals are open on the laptop of a developer who maintains a recipe-testing assistant on self-hosted Claude Managed Agents with Docker Compose. She's partway through restoring a database backup. Only the `cma-server` service is up, and she has just used the second terminal, which is pointed at the server as a client, to revoke some keys again. She wants the sandboxes back.

She should start any workers that she stopped, switch to the first terminal, and bring up the rest of the stack:

```bash
docker compose up --build -d
```

The choice of terminal matters. Running `docker compose` in the client terminal would pass the client's variables to the server.

Before running the command, she should copy any needed `/workspace` files from sessions created since the backup. Starting the sandboxes deletes them permanently, whether or not idle cleanup is off.